It is time for Kwame's scheduled refresh of encryption keys, and his first plan is to create a new key and swap it onto the team's Anthropic Workspace in place of the old one.

That swap is not possible. A Workspace's `external_key_id`, the ID of its customer-managed encryption key (CMEK) configuration, is write-once. The documentation for the `anthropic_workspace` data source in the Anthropic Terraform provider states that "once a key is attached to a Workspace it cannot be detached or replaced."

Rotation happens somewhere else. To rotate key material, Kwame rotates the underlying key on his cloud KMS, the key management service that holds it. The `external_key_id` stays the same afterward, so any Terraform output that reads the attribute shows the same value before and after the rotation.